**Questions admins ask before committing to an AWS KMS key in Claude**

*How far does one key reach?* That depends on the product. Customer-managed encryption keys (CMEK) let an organization protect its Claude data with its own key, such as one created in AWS KMS. On Claude Platform, the key is added, then verified, then attached to a workspace. On Claude Enterprise, there is no workspace step: one key is added, and it covers the whole organization.

*Can a Claude Platform workspace be switched to a different key later?* No. Attaching a key to a workspace is permanent. The key can't be taken off the workspace, and another key can't take its place.

*Can a Claude Enterprise organization hold a second key, or drop the first?* No to both. Claude Enterprise accepts only one key, and adding it can't be reversed. The key can be neither removed from the organization nor replaced.

*What happens if someone deletes the key?* In both products, Anthropic can't recover the data that the deleted key protects.

*Will Claude Enterprise users notice anything?* They can. Adding the key turns off or alters some features, and it does so for every user in the organization. Once the key is in place, the admin should tell users which features changed.

*Is there a way to try CMEK on Claude Enterprise first?* Use a separate organization for the trial. The key in the main organization is permanent and affects everyone, so that organization is the wrong place for an experiment.